A supervisor lets a long run explore an open-ended question about prime gaps and wants to be told if the target statement shifts along the way.

The `/math-proof:siege` skill in the math-proof plugin for Claude Code announces such shifts. The goal is the headline claim that the plan judge, a sub-agent, sets in round 1. When the judge replaces, raises or returns to a goal, its reply contains a sentence beginning "Goal change:". If the `ledger.py` script accepts that plan with a `WAVE` or `CONCLUDE` verdict, the skill has Claude quote the sentence to the user as one line and record the same line in `state.md`. The line is a notice, not a question. It goes in the same message as the next tool call, because a message of text alone would end the turn.